An author of a Model Context Protocol (MCP) server sometimes wants to hand clients ready-made instructions so that nobody has to compose a request from a blank page. The MCP server feature for this is called prompts. The author writes the instructions in advance, shapes them into a well-crafted template, and exposes them from the server. Clients then pick up that template and use it, instead of drafting their own wording for the same task.